**Lab exercise: build a baseline for raw tool-loop requests**

*Goal.* Keep a known pair of Claude Messages API request bodies to compare against your own. A tool loop is the exchange in which Claude calls a tool and your code answers with a second request. Direct inspection of the JSON matters when you call the API without an SDK or debug what your code sends.

*Step 1: confirm your platform.* The tool loop with thinking is stable on the Claude API, Claude Platform on AWS, Amazon Bedrock, Amazon Bedrock (bedrock-runtime), Microsoft Foundry, and Claude Models on Google Cloud in both its Anthropic managed and Google managed forms. It is ZDR eligible; restrictions apply to Covered Models.

*Step 2: confirm your model.* The supported IDs are `claude-haiku-4-5-20251001`, `claude-haiku-5-5`, `claude-sonnet-4-6`, `claude-sonnet-5`, `claude-sonnet-5-5`, `claude-sonnet-5-6`, `claude-opus-4-5-20251101`, `claude-opus-4-6`, `claude-opus-4-7`, `claude-opus-4-8`, `claude-opus-5`, `claude-opus-5-5`, `claude-opus-5-6`, `claude-mythos-preview`, `claude-mythos-5`, `claude-mythos-5-1`, `claude-mythos-5-2`, `claude-fable-5`, `claude-fable-5-1` and `claude-fable-5-2`.

*Step 3: list the top-level keys.* Anthropic's weather example is the baseline. Its request bodies have `model`, `max_tokens`, `tools` and `messages`, and no other key.

*Step 4: look at the first response.* With only those keys sent, `claude-opus-5-6` in the example returns a `thinking` block with empty text, followed by the `tool_use` block that requests the tool.

*Step 5: diff the two requests.* In the baseline, `"model": "claude-opus-5-6"`, `"max_tokens": 4096` and the `tools` array containing `get_weather` are identical in both bodies. The `messages` array is the single difference: it has one entry in the first request and three in the second. If your second request for a one-call loop has lost `tools` or has fewer than three messages, compare the code that builds it with the baseline.